# Design note: why an MCP server used from Claude Code validates its own arguments

The input schema that an MCP (Model Context Protocol) server declares is not always the one Claude works from. Claude Code alters it in two situations so that a tool stays callable, and both put argument checking on the server.

**Root-level combinators.** A combinator is `anyOf`, `oneOf`, or `allOf`. The Claude API doesn't accept one at the top level of a tool's input schema. Claude Code responds by merging the properties of all branches into a single object. The server then receives whichever arguments Claude chose, so it has to keep validating their combination.

Merging isn't guaranteed. The tool is skipped when Claude Code can't produce a schema that the Claude API accepts, and also when feature flag fetching is on but the flags haven't arrived. Either way, the reason goes into the `claude --debug=mcp` log.

**Schemas refused at request time.** The API may reject a tool's schema in a request. Claude Code then removes some or all of that schema and resends the request, so Claude can still call the tool. The debug log names the tool in a line containing `the API refused this tool's input schema`. Before v2.1.300, each turn that included the refused schema failed with a 400 error naming the tool by its position.

**Decisions for maintainers.**

- Check incoming arguments in the server, since Claude's calls might not match the declared schema.
- Correct a refused schema on the server. The log line closes with `The API said:` and the API's reason for the rejection.